Priya is the only HR generalist at a veterinary clinic group, and managers keep asking her about staff pay, earnings, addresses and people who have come back after leaving. The records live in Gusto, and she would like to ask about them from Claude.

The Gusto plugin in the Claude marketplace connects Claude to a Gusto account, and its tools, the named actions that it offers, include seven about employees and compensation:

- `list_employees`
- `get_employee`
- `get_employee_earnings_summary`
- `list_employee_home_addresses`
- `get_employee_home_address`
- `get_employee_rehire`
- `get_compensation`

Going by the names, her pay questions match `get_compensation` and `get_employee_earnings_summary`, address questions match the two home address tools, and returning staff match `get_employee_rehire`. The plugin's listing says that users ask questions in natural language, so Priya can phrase her requests in ordinary words.